**Where to control Claude for one Slack workspace or channel**

To switch Claude on or off in a particular Slack workspace or channel, or to choose which version runs there, start at `claude.ai/admin-settings/claude-tag`. Under **Claude's access**, the **Channels** tab lets you pick a workspace or search for a channel by name. The page that opens holds that scope's enable switch and its **Claude Tag version** setting. Team plan organizations usually don't see these two Claude Tag controls, because a single switch on the **Slack** page replaces them.